# How to allow a domain for WebFetch in Claude Code

WebFetch is the tool Claude Code uses to look things up on web pages. These steps approve a site ahead of time.

1. **Choose the rule's scope.**

   | Scope | Rule |
   | :- | :- |
   | One domain | `WebFetch(domain:example.com)` |
   | Its subdomains | `WebFetch(domain:*.example.com)` |
   | Every site | `WebFetch` or `WebFetch(domain:*)` |

2. **Add the rule to `allow` in a settings file.** This one covers a domain and its subdomains:

   ```json
   {
     "permissions": {
       "allow": [
         "WebFetch(domain:example.com)",
         "WebFetch(domain:*.example.com)"
       ]
     }
   }
   ```

   Picking **Yes, and don't ask again for `<domain>`** at a permission prompt that offers it also approves the domain.

3. **Check that it loaded.** Run `/permissions` in a session. The dialog lists the rule, and selecting it reveals the settings it came from.

4. **Consider the effect on the sandbox.** A `domain:` allow rule also opens that domain to sandboxed Bash commands. The exception is a setting, such as the managed `allowManagedDomainsOnly` key, that makes sandboxing ignore the rule.

The link with the sandbox runs one way. Putting a domain in the sandbox's `allowedDomains` list doesn't approve WebFetch fetches, and the permission prompts keep coming until a WebFetch allow rule exists.

An allow rule doesn't guarantee a successful fetch either. The URL must still pass the WebFetch domain safety check, which is separate from your permission rules and applies unless you turn it off with `skipWebFetchPreflight`.